A symlink named `libmeetingsdk.so.1` that points to `libmeetingsdk.so` is a required final step when laying out files for a headless Zoom bot:

```bash
cd demo/lib/zoom_meeting_sdk && ln -s libmeetingsdk.so libmeetingsdk.so.1
```

Before it, `lib*.so` and `qt_libs` are copied to `demo/lib/zoom_meeting_sdk/`, `translation.json` goes to `demo/lib/zoom_meeting_sdk/json/`, and the headers in `h/*` go to `demo/include/h/`. All of these files come from `zoom-meeting-sdk-linux_x86_64-{version}.tar`, fetched from marketplace.zoom.us and unpacked with `tar xzf`. The Zoom plugin's `meeting-sdk/linux` skill in anthropics/knowledge-work-plugins gives this procedure for setting up the Zoom Meeting SDK for Linux.